A new workspace is what Anthropic recommends for customer-managed encryption keys (CMEK) on Claude Platform and Claude Platform on AWS. The reason is timing. If the key is attached before the workspace has received any request, it takes effect with the first request. A workspace that is already in use can instead wait up to a day, and data written in the meantime stays under Anthropic's key.